**The key advantage of MCP resources**

Resources on a Model Context Protocol (MCP) server are read-only endpoints that expose data, and their key advantage is that clients can fetch that data proactively, without relying on tools or complex interactions. Document mentions are a feature that benefits from this. When a user references a document, its content is injected into the prompt automatically, based on that reference.